**A nightly cleanup job removes the last banned site**

An esports news bot keeps a ban list of rumor sites, and a nightly job adds new offenders, drops expired ones and updates the agent. One night the final entry expires and the update fails.

The job sent an empty list. In Claude Managed Agents (beta header `managed-agents-2026-04-01`), an `allowed_domains` or `blocked_domains` list on `web_search` or `web_fetch` must hold 1 to 64 domains, each 1 to 255 characters, with none repeated. An empty list is rejected as ambiguous with a 400 `invalid_request_error`. To apply no restriction, omit the field or send `null`.

This Python fragment leaves the field out when nothing is banned:

```python
banned = sorted(set(banned))
config = {"name": "web_search"}
if banned:
    config["blocked_domains"] = banned
```

The `set` removes exact repeats. The job also needs a guard at the upper end, since a 65th domain breaks the size limit.